**Questions and Answers on Extending a Claude Managed Agent**

These answers follow `cma-primitives.md`, the Claude Managed Agents inventory in Anthropic's launch-your-agent repository. It was refreshed on 2026-09-21 and defers to the live public docs wherever the two differ.

*What can an agent do before anything custom is added?*
Adding `{"type":"agent_toolset_20260401"}` enables `bash`, the file tools `read`, `write`, `edit`, `glob` and `grep`, and the web tools `web_fetch` and `web_search`. All are on by default.

*What happens to a very long tool result?*
Past 100,000 characters, or about 25k tokens, it spills automatically into a sandbox file, and a truncated preview is left in its place.

*How should a custom tool, one the client executes, be designed?*
The inventory gives four practices: describe the tool in great detail, combine related operations into one tool selected by an `action` parameter, namespace the names, and return only high-signal output.

*How is a custom skill uploaded?*
A skill is filesystem-based, on-demand expertise. Send it to the Skills API at `POST /v1/skills`, zipped or as files; it is stored in the workspace under a `skill_*` id.

*Does that upload need a beta header?*
No, because the Skills API is out of beta. The call that attaches the skill to an agent is still a Managed Agents beta call.

*Can skills come from a repository instead?*
Yes. If the session mounts the repository as a `github_repository` resource, anything at exactly `.claude/skills/<name>/SKILL.md` in its root is found automatically, without an upload or a `skills[]` entry. This is limited to cloud sandboxes and depends on the `read` tool. The scan happens once, at session start, against the checked-out branch or commit.

*Is mounting a repository risky?*
Its skills are agent instructions, so only trusted repositories should be mounted.